On her laptop, an architect keeps a building specification that she wants to open with Claude and mark up together. The document is not online, so she wonders whether it can be shown at all.

The `view-pdf` skill of the PDF Viewer plugin (GitHub repository anthropics/knowledge-work-plugins) accepts local PDF files, on one condition: the path must be under the client's MCP roots. The plugin runs through a local MCP server, which renders documents in a live viewer, and a local path counts as supported only when it falls under those roots.

To see what is reachable, Claude can call `list_pdfs`, which takes no arguments and lists the available local PDFs and the allowed local directories. When the specification sits in an allowed location, Claude passes its local file path as the `url` argument of `display_pdf`, and the file opens in the viewer.